**Settings to keep when reinstalling Claude Managed Agents sandboxes over existing objects on GKE**

A fresh `helm install` over objects that already exist does not remove a network policy that changed settings would otherwise drop. That matters for the recovery reinstall of the `cma-sandboxes` chart, run when GKE removed the `v1alpha1` Agent Sandbox API ahead of the release's move to `v1beta1`. Keep the `egress` and `gke` settings of the Claude Managed Agents release unchanged, with one exception: remove `gke.sandboxAPIVersion`. No sandbox, volume or network policy is deleted by the recovery. Only three things go: the SandboxTemplate, the SandboxWarmPool (the two objects Helm cannot update), and Helm's release history.